At a veterinary clinic, the receptionist wants a button that texts a pet owner when a prescription is ready, and another that faxes a referral letter to a specialist. The clinic's part-time programmer is wiring these buttons to the receptionist's Zoom Phone line and has to pick an OAuth scope, the named permission a Zoom app asks for.

According to the classic scopes reference in the Zoom plugin (partner-built/zoom-plugin in anthropics/knowledge-work-plugins), the scope `phone:write` is associated with three APIs that match the job. "Post SMS message" covers the text. "Upload fax file" and "Send fax" cover the referral letter. The reference describes `phone:write` as "View and manage your phone information", so it suits an app that acts on the receptionist's own line. The programmer adds `phone:write` to the app's scopes.